**A saved selection isn't proof that writes work**

No error on save doesn't mean Anthropic can write to the Amazon S3 bucket you just picked for an Enterprise Frontier Safeguards (beta) workspace. If the bucket's IAM roles were removed, put them back before selecting it. The gap exists on Claude Platform on AWS and in setups whose roles have fixed names, where Anthropic performs no check before saving a bucket whose status is **Draining**, the status of a bucket that workspaces have stopped using.